**Q: I assume the cowork-plugin-customizer skill only checks for GitHub when it works out where a team keeps its code. Is that right?**

No, it covers more than GitHub. The skill's `search-strategies.md` reference, part of the cowork-plugin-management plugin in Anthropic's knowledge-work-plugins repository, names three products in its source control category. The first suggested search is "GitHub" OR "GitLab" OR "Bitbucket". A second search uses workflow vocabulary in place of product names: "pull request" OR "merge request".

The reference also lists two clues to look for when identifying an organization's source control tool during plugin customization: repository links and CI/CD mentions.